**Does adding MCP tools to a Claude Managed Agents agent mean giving up the built-in tools? And how is the built-ins' permission policy set in Java?**

One agent can have both. Call `.addTool(...)` twice on `AgentCreateParams.builder()`: once for the built-in toolset, `BetaManagedAgentsAgentToolset20260401Params`, and once for the MCP toolset. The built-in toolset's default permission policy goes in its `defaultConfig`.

```java
.addTool(BetaManagedAgentsAgentToolset20260401Params.builder()
    .defaultConfig(BetaManagedAgentsAgentToolsetDefaultConfigParams.builder()
        .permissionPolicy(BetaManagedAgentsAutoPolicy.builder().build())
        .build())
    .addConfig(BetaManagedAgentsWebFetchToolConfigParams.builder().enabled(false).build())
    .addConfig(BetaManagedAgentsWebSearchToolConfigParams.builder().enabled(false).build())
    .build())
.addTool(BetaManagedAgentsMcpToolsetParams.builder()
    .mcpServerName("github")
    .build())
```

This fragment for the Anthropic Java SDK's beta agents API sets the default to `BetaManagedAgentsAutoPolicy` and disables the two web tools. It assumes the same builder chain declares an MCP server named `github` through `.addMcpServer(...)`.